**We run a customer portal and a help center on Salesforce. I was told the Cirra AI Salesforce Admin plugin can show me those sites. Is that true?**

It is. The plugin includes a skill called sf-experience-cloud, described in the Claude marketplace as a "Salesforce Experience Cloud site expert." The skill is meant for listing or inspecting Experience Cloud sites, a category that covers communities, portals and help centers, so both of your sites fit. With Cirra AI Salesforce Admin, sf-experience-cloud is also the skill to use for seeing which Experience Builder templates are available.